**Q: How does the ai-readiness skill decide which AI project goes to the top of the list?**

It ranks by money. The ai-readiness skill (titled Portfolio AI Readiness), part of the private-equity plugin in Anthropic's financial-services GitHub repository, scans a firm's portfolio companies for AI opportunities and stacks them into one ranked list. Its instruction to Claude is "Rank by dollars, not excitement." The skill illustrates the rule with a comparison: a boring accounts payable (AP) automation that saves $400k at a company with $40m in revenue beats a flashy customer-facing chatbot every time. Dollar impact, measured as annualized EBITDA contribution net of tool cost, is the first ranking criterion the skill lists, ahead of speed to value and probability.